**Intapp Celeste on the Claude Marketplace**

Intapp Celeste is an entry on the Claude Marketplace, found at claude.com/marketplace/plugins/intapp-celeste. What it offers is a connector, an integration through which Claude gains access to Intapp Celeste products. The listing sums up its purpose in a single line: "Securely, compliantly access Intapp Celeste products". The words secure and compliant are the listing's own characterization of that access. An "Add to Claude" link appears on the page beneath that summary line.